**Q: Do I have to enable fork mode before I can fork a conversation myself in Claude Code?**

No. Fork mode governs whether Claude can start a fork (a subagent that inherits the conversation so far) on its own. It is on by default from v2.1.302, and in interactive terminal sessions from v2.1.232.

Starting one yourself works whether fork mode is on or off. Type `/subtask` followed by the task:

```text
/subtask draft unit tests for the parser changes so far
```

This forks the conversation to draft tests while you continue implementing in the main session. You don't supply a name, because Claude Code names the fork from the first words of the task. One exception applies: with agent view turned off, `/subtask` isn't available and `/fork` starts the forked subagent instead.